**Request looks valid, still 400. Could it be our account setup?**

*I've checked my syntax three times. The request groups Claude spend by a project tag.*

Possibly. Two setup problems produce a `400` in the Usage and Cost Analytics API's beta reports by project tag (beta header `analytics-usage-cost-2026-08-24`), and neither is a syntax mistake.

First, your organization might not have access to project tags. The support article "Track spend by cost code with project tags" explains who has access.

Second, the request might group by a tag key that your organization hasn't created. Open the tags page in claude.ai at https://claude.ai/admin-settings/tags and compare the key in your request with the tag's name there.